**vidiq-next-video-planner**

`vidiq-next-video-planner` is a component of the vidIQ plugin for Claude that ranks original next-video opportunities for an authorized YouTube channel. The ranking uses five inputs: channel fit, competitors, outliers, search demand, and trend timing. According to the plugin's listing in the Claude plugin marketplace, the component is meant for topic selection and evidence-based briefs.